Customer-owned storage on Google Cloud Storage for Enterprise Frontier Safeguards (EFS), a beta feature, can be set up in two ways. With the Claude Console, you create the bucket with Terraform and connect it in the Console. With the Admin API, you register the bucket through the API, create it using a Terraform file obtained from the Claude Console, and then activate it through the API.